**Q: Some of our Windows networks can't get to `downloads.claude.ai`. Does that rule out Claude Desktop for those sites?**

It does not. For networks that cannot reach `downloads.claude.ai`, deploy the Claude Desktop offline installer instead of the standard package. The standard package relies on the app downloading certain components from that host, and the offline installer already includes them. Two related points apply to a Claude for Government fleet. A device that already has the standard package has its own procedure to follow, "Replace the standard package with the offline package on Windows". Keeping devices on those networks from updating themselves is handled separately, under the Automatic updates guidance.